# On-call runbook: `encryption` check on a Google Cloud Storage attach

**Scope.** Customer-owned storage for Enterprise Frontier Safeguards (beta), with a Google Cloud Storage bucket that is attached to a workspace through the Admin API.

**Recognize it.** The attach request returns a 400 error. This Python function takes the HTTP status and the parsed response body:

```python
def default_key_changed(status, body):
    details = body.get("error", {}).get("details", {})
    return (
        status == 400
        and details.get("error_code") == "storage_verification_failed"
        and any(c.get("check") == "encryption"
                for c in details.get("failed_checks", []))
    )
```

**Cause.** The bucket's default encryption key is no longer the key it had when it was activated. Anthropic compares the two on every attach, so an earlier successful attach doesn't exempt the bucket. The setup file sets that default key, and it shouldn't be changed.

**Repair.**

1. Open the folder from which the setup file was applied.
2. Apply again with the same values, and confirm that the plan destroys nothing. This sets the default key back.
3. Send the attach request again.

**Leave the other key enabled.** Restoring the default doesn't re-encrypt anything. Objects written while the other key was the default remain encrypted with that key.

**Escalate** to your Anthropic account team in two cases: the key can't be set back, or your organization wants to use a different key. The follow-on work is to register a new bucket under a new name and apply a new setup file from a new, empty folder. Contact the account team before either of those actions.